Returning from a week away, a partner named Owen cannot remember which client his legal AI setup was last pointed at. He starts hunting for some hidden settings file that would tell him.

No such file exists in the ai-governance-legal plugin of Anthropic's claude-for-legal repository. Its matter-workspace skill treats one line as the single source of truth for which matter is active: the `Active matter:` line under `## Matter workspaces` in the practice-level CLAUDE.md, the plugin's practice profile. There is no separate state file. Running `/ai-governance-legal:matter-workspace switch <slug>` edits that line to carry the slug, the matter's short name. Running `/ai-governance-legal:matter-workspace none` detaches from every matter. The line then looks like one of these two:

```
Active matter: zenith-renewal
Active matter: none — practice-level context only
```

Owen only has to read that line.